**Q: I administer our AGRI setup. If someone on my team connects Claude, does Claude get broader access than that person has?**

It doesn't. The Claude marketplace listing for the agri-mcp.tcit.cl connector states that actions run with the permissions of the connected user. Claude therefore works in AGRI, the cloud farm-management platform, under the same rights as the person whose account is connected. The listing adds a second limit: actions are scoped to that user's tenant, meaning the AGRI environment the user belongs to. There is also a prerequisite, which is that the connector requires an AGRI account in the first place.